The web search tool keeps its standard price when a Claude Managed Agents session triggers it: $10 USD per 1,000 searches. A research session that performs 200 searches adds $2 USD to its bill, on top of tokens and session runtime. On the Claude API, each search counts as one use however many results it returns, a search that fails with an error is not billed, and the results count as input tokens. Amazon Bedrock is the exception to these Managed Agents rates, since AWS bills usage there.